The Etherscan connector for Claude handles lookups of individual transactions. Given a transaction's hash, the identifier for that transaction, Claude can fetch it and check both its status and its receipt. Four of the connector's tools relate to this work: `get_transaction_by_hash`, `get_transaction_status`, `get_transaction_receipt` and `get_transaction_receipt_status`. Like the rest of the connector, they are read-only according to its listing.